**Recognizing that Claude wants to wait**

A Claude API response ends with a `stop_reason` of `tool_use` and holds this block:

```json
{ "type": "tool_use", "id": "toolu_02", "name": "wait", "input": { "timeout_seconds": 120 } }
```

It has the same form as a request for any tool that your application runs. The 120 is Claude's own limit for this one wait. The input may be absent, since it's optional, and the API takes no action on it. What you're looking at is a call to the wait tool, part of async tools on models that support them.